On Claude Platform on AWS, the browser and computer use SDK toolsets (beta, Python and TypeScript, through the Messages API) lose one family relative to the Claude API. Claude Mythos 5.2, 5.1 and 5 are not listed. Everything else carries over, for a total of 11 models that can operate a browser or desktop: Claude Fable 5.2, 5.1 and 5, Claude Opus 5.6, 5.5, 5 and 4.8, Claude Sonnet 5.6, 5.5 and 5, and Claude Haiku 5.5.